Replies from sessions still in progress are dropped, leaving only a log line, when `LINEAR_CLIENT_SECRET` is rotated in the Linear bridge for Claude Managed Agents, because their `linear_route_sig` signatures no longer verify. Forks need to keep the order of operations too: read the session metadata, verify the signature before any call to Linear, deliver the reply, and only then delete the signature. Both warnings come from `managed-agents/linear/skill.md` in the anthropics/claude-quickstarts repository.